# Self-test: predict the behavior of a Claude orchestration loop

These exercises concern Anthropic's Python example of an orchestration mode on the Claude API, in which subtasks run as parallel subagents (nested agent loops with bash and `report_findings` tools) and results are saved in a JSON journal keyed by the prompt's SHA-256. Predict each outcome, then read the answer.

**1. A response contains two bash `tool_use` blocks. How many messages go back?**
One user message holding two `tool_result` blocks. Each has `tool_use_id` set to its `block.id`, along with `content` and `is_error`.

**2. A `tool_use` block names `grep_repo`, which the loop does not recognize.**
The block still gets a `tool_result`. Its content is "unknown tool: grep_repo" and `is_error` is true.

**3. The `stop_reason` is `pause_turn`.**
No tool runs. The assistant content has already been appended, so the loop sends the next request.

**4. The `stop_reason` is neither `pause_turn` nor `tool_use`.**
The subagent returns its text blocks joined together. For `max_tokens`, a truncation warning is added.

**5. The same prompt appears twice in one fan-out wave. Does the journal merge them?**
It is not designed to. Deduplication works across runs, not within a single wave.

**6. A week later, an identical prompt is dispatched and the journal file still exists.**
The recorded result is returned. Deleting the journal file is the way to start fresh.

**7. Ten threads finish together and call `journaled(prompt, compute)`. What protects the file?**
A `threading.Lock` guards each write. Inside the lock, the journal is dumped to a temporary file and then swapped in:

```python
temp = f"{JOURNAL_PATH}.tmp"
with open(temp, "w") as file:
    json.dump(journal, file)
os.replace(temp, JOURNAL_PATH)  # atomic on POSIX and Windows
```